The S&P Global tear-sheet skill (anthropics/financial-services) requires a footer on every page of every tear sheet, for every audience type. It has exactly two centered lines in 7pt italic #666666 text. Line 1 reads "Data: S&P Capital IQ via Kensho | Analysis: AI-generated | [Month Day, Year]", and line 2 reads "For informational purposes only. Not investment advice." The text goes in the actual document footer, not inline in the body, and its wording must be identical across audience types for the same company.